**After my script updates our Claude IP allowlist, I smoke-test immediately and everything passes. Can I close the change ticket?**

An immediate test proves little. Changes made through the IP allowlist Admin API (beta) can take up to 15 minutes to reach your traffic, and that includes removals. A system whose range you dropped by accident may keep working during your smoke test and fail afterwards. In Claude Enterprise, some connections take longer than 15 minutes, so allow more time there.

Keep the ticket open through that window and watch your applications for 403 responses. If they appear, find the address that you missed and add it: read the list again, include the missing range, and send the full list back.